**Q: Following the Claude Cookbook classification guide in Python. Do I need to set up a vector database service for the retrieval part?**

The guide "Classification with Claude" builds its own simple `VectorDB` class, which handles embedding storage and similarity search with VoyageAI's embedding models. Its constructor looks like this:

```python
import os
import voyageai

class VectorDB:
    def __init__(self, api_key=None):
        if api_key is None:
            api_key = os.getenv("VOYAGE_API_KEY")
        self.client = voyageai.Client(api_key=api_key)
        self.embeddings = []
        self.metadata = []
        self.query_cache = {}
        self.db_path = "./data/vector_db.pkl"
```

When no key is passed, it reads the `VOYAGE_API_KEY` environment variable to create the `voyageai.Client`. The object keeps the embeddings, their metadata and a query cache, and the database path is `./data/vector_db.pkl`. The guide lists the VoyageAI key as optional, since its embeddings are pre-computed.